On an `advisor_20260301` definition, `max_tokens` is a per-call ceiling on everything the advisor model produces, its thinking and its text combined. The advisor is the stronger model that the executor consults through this beta Claude Messages API tool (header `advisor-tool-2026-03-01`). The integer cannot be lower than 1024. When the field is absent, the advisor model's own output cap is used.

```json
{
  "type": "advisor_20260301",
  "name": "advisor",
  "model": "claude-opus-5-6",
  "max_tokens": 2048
}
```